How does Claude learn which earlier request a finished job belongs to? A developer at a chip design company, whose assistant runs logic synthesis for minutes at a time, had been pasting text such as "output for the synthesis you asked about" into the chat.

Async tools on the Claude API make the link explicit. The application first answered the synthesis call, `toolu_01`, with a running result, a `tool_result` block with `"status": "running"`. To deliver the output, called a late result, it adds another `tool_result` block carrying that same `tool_use_id` to its next `user` message:

```json
{
  "type": "tool_result",
  "tool_use_id": "toolu_01",
  "content": "Synthesis finished. Timing met on all paths."
}
```

The `tool_use_id` is what attaches the output to the earlier call. This result is the final one, so it needs no `status` field. The request must still list the wait tool (`wait_20261101`) in `tools`.